A backend engineer builds Model Context Protocol (MCP) servers in two languages. She wants to know whether anyone makes sure the official libraries for both keep pace with the protocol and feel alike, or whether each drifts on its own.

That job belongs to the MCP SDK Working Group. Its mission is to keep the official MCP SDKs consistent, conformant, and current with the specification. The group does this in three ways. It coordinates the implementation of new protocol versions across languages. It governs the SDK Tiering System, under which official SDKs get published tier assignments. It also establishes shared design patterns where they make sense. The intended result for this engineer is a coherent experience across SDKs, while each SDK still reads as idiomatic code in its own language.